`ant messages count-tokens` brings Claude API token counting to the shell through the `ant` CLI. Two flags define the request. `--model` takes the model ID, such as `claude-opus-5-6`, and should name the model that will be used for inference because counts are model-specific. `--message` takes the message to be counted, written with a `role` and a `content`.

```sh
ant messages count-tokens --model claude-opus-5-6 \
  --message '{role: user, content: "@./CLAUDE.md"}' \
  --transform input_tokens -r
```

Here the content points to a file with an `@` prefix.